Lena works in a marketing team on a computer that can't run virtual machines. She asks Claude in Claude Desktop on third-party (3P) to turn her campaign figures into an Excel workbook and receives a CSV file. She suspects a bug.

The behavior is expected. Claude Desktop normally runs a virtual machine on the device for tasks, in which Claude works with files and tools. In Claude Desktop 20.3155.0 or later, users can also run tasks on a device that can't run that virtual machine, with two limits:

* Claude can't run shell commands in the task.
* Claude can't create Word, Excel, PowerPoint or PDF files, and writes Markdown, HTML or CSV files instead.

Lena can keep working with the CSV output. For a real Excel workbook created in a task, she needs a device that can run the virtual machine.